Twenty-seven seconds was the fastest time, and 29 minutes the average, for criminal intruders in 2025 to move from their first compromised system to a second one, according to CrowdStrike. Going from initial access to data exfiltration took 72 minutes in the quickest quarter of cases investigated by Palo Alto Networks Unit 42. Anthropic's Michael Moore cited both findings to argue that incident response plans must expect faster, overlapping incidents, in his December 18, 2026 article "Seven security projects for defenders to start now."